`GET /v1/organizations/analytics/cost` is the endpoint that Anthropic recommends for new integrations that report an organization's Claude API costs. It is part of the Usage and Cost Analytics API, and it is to be used instead of `GET /v1/organizations/cost_report`, which belongs to the legacy Usage and Cost API. Integrations already built on the legacy API can be moved over, and Anthropic's guide "Migrate from the Usage and Cost API" covers that move.